"It froze again," reports a print shop's production manager about the agent that prepares job tickets. The logs show no crash, only a quiet session in which one tool stopped while the others had run straight through.

The difference lies in two fixed permission policies of Claude Managed Agents. Tools on `always_allow` execute automatically. A tool on `always_ask` does the opposite: the session emits `session.status_idle` with `stop_reason.type` set to `requires_action`, then waits for the client's answer. The shop's app should treat that event as a prompt for a decision and reply with a `user.tool_confirmation` carrying the triggering event's ID:

```json
{ "type": "user.tool_confirmation", "tool_use_id": "sevt_abc123", "result": "allow" }
```

One exception applies to async tools: only the call that asks for confirmation waits, and `session.status_idle` might not come.